Logs from a consulting firm's internal research agent show few lookups. Given a document search tool and a question about past client projects, Claude Opus 4.8 often works out an answer by reasoning alone. The developer, who runs it at `medium` effort, wants it to search more.

Claude Opus 4.8 tends to favor reasoning over tool calls, and in most cases that produces better results. When a product needs more tool use, effort is a useful lever. This parameter trades token spend against intelligence, and raising it increases tool usage, especially in knowledge work like this agent's. At `high` or `xhigh`, Claude Opus 4.8 shows substantially more tool usage in agentic search and coding. The developer can move the agent from `medium` to `high` or `xhigh` and compare how often it searches.